A newsletter writer covering digital assets has a factual question for tomorrow's issue about activity on one blockchain. She wants the answer to come from querying the data rather than from someone's social media post, and she has the Allium plugin added to Claude.

The plugin includes a command for this, `/allium-query`. Allium's listing in the Claude marketplace describes it in one line: "Answer a blockchain data question with SQL against Allium." SQL is the query language used to ask questions of database tables, so the answer comes from a query run against Allium's blockchain data. According to the listing, that data spans 135+ chains. She uses `/allium-query` for her question and gets an answer based on that SQL query.